A parser in a student-housing sublet app fills form fields by reading tagged sections of a summary. It works for short subleases but breaks on long ones, because the developer's merge prompt asks Claude for a free-form overview.

Anthropic's meta-summarization example for the Claude API (chunks summarized separately, then combined, defaulting to `claude-opus-5-6`) avoids the mismatch by repeating the single-document format instructions in the final prompt:

```text
Provide the summary in bullet points nested within the XML header for each section. For example:

<parties involved>
- Sublessor: [Name]
// Add more details as needed
</parties involved>

If any information is not explicitly stated in the document, note it as "Not specified". Do not preamble.
```

Three rules carry over: bullet points inside an XML header per section, "Not specified" for anything the document doesn't explicitly state, and no preamble. Both paths then request the same structure, so one post-processing step can parse out the sections.